**Giving every user of a Linux host the same skills in Claude Desktop remote sessions**

When several people connect to one Linux host through Claude Desktop SSH remote sessions and all of them need an identical set of skills, the deployment happens on the host rather than on each person's device. The administrator adds every skill at this path, replacing `<skill-name>` with the name of the skill:

```
/etc/claude-code/.claude/skills/<skill-name>/SKILL.md
```